Light gray #CCCCCC is the color for the subtle table gridlines on an investment banking company profile slide with a four-quadrant layout. Two other touches accompany them: a thin horizontal line separating the upper quadrants from the lower ones, and the company's logo at top right, used only when it is available. All three are requested, in addition to header accent bars in the brand color, by fsi-strip-profile, a skill in the investment-banking plugin of the anthropics/financial-services repository that Anthropic publishes.